Five minutes and 25 seconds, or 325 seconds, is the wait before a hung wrapped MCP tool call fails on a Claude Managed Agents (beta) self-hosted worker written with the Go SDK, assuming no timeout was configured on the MCP client. At that point the call becomes an error tool result. What fires is the worker's tool call limit, the same backstop that the Python SDK's worker uses.